Suppose a plant would rather have content written into its SharePoint or BI command-center page than paste it by hand. No skill in Claude for Manufacturing may decide that by itself, because the plugin's guidance on command-center pages calls a write path "not an assumption a skill makes on its own." If the write path is ever genuinely wanted, the write must sit behind an approval gate, and the matter is taken up as a `custom-connector` conversation.